Streaming the response is the right approach once the output limit on Claude Opus 5.6 gets very large, and two common cases reach that size. An agentic coding workload should use the full 128,000 tokens that the model allows. A non-coding or other workload running at `xhigh` or `max` effort should begin with 64,000. Both figures are values for `max_tokens`, the request's output limit.